**When Claude asks for a deposit account during TRES matching, and when it does not**

Users have typically already chosen a deposit account when they created a bill or invoice in their ERP, so asking again is often unnecessary. A non-null `erpBills.results[].depositAccount.id`, or `erpInvoices.results[].depositAccount.id` for an invoice, is taken as is and appears only in the summary. The question comes up only when nothing is pre-set: Claude queries `integrationAccount(integration: <erpId>, first: 100)`, lists the cash, wallet and crypto general ledger accounts of type ASSET with numbers, and captures the chosen `integrationAccount.id`. This resolution order belongs to `tres-invoice-bill-matching`, a skill of the TRES Finance plugin for Claude Code.